**I marked a folder read-only in our Claude Desktop 3P config, so nothing Claude does can change it, correct?**

That holds in the Claude tab but not everywhere. In Claude Desktop on third-party (3P), an `allowedWorkspaceFolders` entry with `mode` set to `ro` lets the agent view and search the folder, and it cannot modify the folder in a task in the Claude tab. Code sessions are different. In Code sessions other than SSH remote sessions, read-only applies to Claude's file tools only and isn't enforced for shell commands, so `ro` doesn't stop a shell command from writing there. SSH remote sessions have their own handling of read-only folders on the remote host.